During testing, a paint manufacturer's color adviser wrote a limerick and then a cover letter for someone who asked nicely. The developer's only control was a paragraph in the system prompt asking Claude to stick to paint, yet she had recorded the feature as restricted.

That record doesn't hold under the classification that applies before serving end customers with Enterprise Frontier Safeguards (EFS), or with zero data retention (ZDR) on certain models. An offering is non-promptable when instructions, output, or both are limited, and a limit counts only if the product enforces it. A system prompt alone isn't enough. The product needs guardrails that make an offering non-promptable.

As built, people ask in their own words and can get back whatever they request, so the adviser is promptable. To change the classification, the developer has to add guardrails so the product itself holds the limit on instructions or on output.